When should a hand-written Claude API agent send another request, and when should it print the final text? It continues as long as the latest response asks for tools. Each pass executes those tools, adds Claude's content as an assistant message, adds the results as a user message, and makes a fresh call. The test that decides this is `stop_reason` checking, which compares the field to `"tool_use"`. Below, in Python, `run_tool` is application code that executes a tool:

```python
while response.stop_reason == "tool_use":
    results = [
        {
            "type": "tool_result",
            "tool_use_id": b.id,
            "content": json.dumps(run_tool(b.name, b.input)),
        }
        for b in response.content
        if b.type == "tool_use"
    ]
    messages.append({"role": "assistant", "content": response.content})
    messages.append({"role": "user", "content": results})
    response = client.messages.create(
        model="claude-opus-5-6", max_tokens=1024, tools=tools, messages=messages
    )

final_text = next(b for b in response.content if b.type == "text")
print(final_text.text)
```